Tomás manages a support organization with dozens of Slack channels. He wants the same Plugins and instructions available in all of them and dreads setting that up one channel at a time.

Claude Tag groups such things in a Bundle, which has instructions and can hold Plugins, GitHub repositories, credentials, and domains. The beta Organization API's Attach Bundle endpoint attaches a Bundle to either a Slack channel or a Slack workspace:

```
POST /v1/organizations/claude_tag/bundles/{bundle_id}/targets
```

Attaching at the workspace level solves Tomás's problem, because a Bundle attached to a workspace can be used in the workspace and in every channel in it. One call replaces dozens. For a Bundle meant for a particular team, he would attach it to that team's channel instead. In both cases, the channel or workspace must already be set up.